**Q: I've written tools for Claude by hand before and it wasn't bad. What problem is Model Context Protocol supposed to fix?**

The problem is the workload once a service gets large. Take GitHub, which covers repositories, pull requests, issues, projects, and much more. Without Model Context Protocol (MCP), exposing all of that to Claude means a schema and a function for every tool, including:

- `get_repos()`
- `create_repos()`
- `search_issues()`
- `create_issue()`
- `update_issue()`
- `create_file()`

That list is only a sample, and each entry is code that you have to write, test, and maintain on your own server. Covering all of GitHub's features takes an enormous number of them. MCP addresses this by moving the tools into an MCP Server, a wrapper around GitHub that already contains them.